A mistyped path and a bad credential look different when the Claude API fails to deliver OpenTelemetry spans. Should the path be wrong in the destination's **OTLP endpoint URL** or **Traces endpoint URL**, expect the Console's **Delivery** column to report an HTTP error with status 404 when you hover over **Failing**. Should the authentication header be wrong, the status you're likely to see is 401 or 403.